**Why estimates from old logs miss an eval's real cost**

Budgeting a Claude eval from a survey of historical logs or from dataset medians routinely gives an answer that is wrong by 2-4×. Four things the eval actually runs are absent from those numbers: its mode flags, its cache state, its agentic turn count and its retries. A trial run through the real runner captures them, so the estimate should come from that pilot run's actual `usage` data and nothing else.